**Q: So Claude runs the regression tests itself and confirms the gates are safe before I get them?**

No, running them is your step. Stage 1 (Default Attack Surface Reduction) of the Claude Security plugin's attack-surface-analysis skill tells Claude to run nothing. Claude delivers the regression suite as `regression.patch` in the stage's directory, a single patch that adds its files under a new folder, `attack-surface-regression/`. It includes a README explaining how to run the suite on the ungated install and then with the gates applied, the gates being the patches that cut off unused default-reachable code. Claude reports every gate as unverified until the user has run the suite.